**One of our archived deployments has vanished from the list I get back from the Claude API. I assumed the list showed everything. What happened?**

The list doesn't show everything by default. `GET /v1/deployments`, part of the Managed Agents beta, leaves archived deployments out unless you ask for them. The switch is the boolean query parameter `include_archived`, whose default is false. Set it to true and archived deployments are included in the results:

```bash
curl "https://api.anthropic.com/v1/deployments?include_archived=true" \
    -H 'anthropic-version: 2026-10-21' \
    -H 'anthropic-beta: managed-agents-2026-04-01' \
    -H "Authorization: Bearer $ANTHROPIC_API_KEY"
```

One restriction applies: `include_archived` cannot be used in the same request as the `status` filter, so remove `status` from your query if you have it there.